**Decision Guide: Call the API Directly or Use an MCP Server?**

An application that gives Claude access to an external service can call that service's API directly, or it can go through a Model Context Protocol (MCP) server, which offers tools for the service. Three questions help with the choice.

**Who will author the tool definitions?**
Calling an API directly means the developer writes the tool definitions. An MCP server arrives with tool schemas and functions already defined, which saves that implementation work.

**How much of the service must Claude reach?**
Broad services make the direct route expensive. GitHub has repositories, pull requests, issues, projects and more, and covering its features without MCP calls for a very large number of schemas and functions. All of that code has to be written and tested, and maintaining it is a continuing burden.

**Who might have built a server already?**
Anyone can create an MCP server implementation. Service providers often make official ones of their own; AWS, for example, might release an official MCP server with tools for its various services.

| | Direct API calls | MCP server |
|---|---|---|
| Tool schemas | Written by the developer | Already defined |
| Tool functions | Written by the developer | Already defined |
| Connecting to the service | The developer's integration code | Handled by the MCP server |

The deciding factor is who does the work. With an MCP server, someone else has already implemented the tools, so the developer does not maintain a complex set of integrations.